# A Slack channel ID is the wrong value for detaching a Claude Tag Bundle

The identifier of a Slack channel or Slack workspace does not belong in the URL when detaching a Claude Tag Bundle through the Claude API. What the request needs after `/targets/` is a string with the prefix `btgt_`, the identifier of the Bundle Target. The beta Detach Bundle endpoint calls this path parameter `target_id`, and it never holds a channel or workspace ID.